Foundational, partner and enterprise skills are the three major types of Agent Skills that Anthropic has seen being built. Foundational skills provide core capabilities for working with documents, spreadsheets and presentations, and examples can be explored in Anthropic's public repository. Partner skills come from companies such as K-Dense, Browserbase and Notion, which build them to make their services agent-accessible. Enterprise skills are proprietary and encode an organization's internal workflows, compliance requirements and institutional knowledge. An Agent Skill is a folder of instructions, scripts and resources that an agent loads on demand.